**Q: In Java, I figured `anthropic-java-google-cloud` replaces the main Anthropic artifact when targeting Claude Models on Google Cloud (Anthropic managed). Can I drop the other one from my `pom.xml`?**

Keep it. Java reaches Claude Models on Google Cloud (Anthropic managed) through `GoogleCloudBackend`, which is in beta, and you declare both artifacts at version 3.27.0:

```xml
<dependency>
    <groupId>com.anthropic</groupId>
    <artifactId>anthropic-java</artifactId>
    <version>3.27.0</version>
</dependency>
<dependency>
    <groupId>com.anthropic</groupId>
    <artifactId>anthropic-java-google-cloud</artifactId>
    <version>3.27.0</version>
</dependency>
```

The same pair is needed if you build with Gradle:

```kotlin
implementation("com.anthropic:anthropic-java:3.27.0")
implementation("com.anthropic:anthropic-java-google-cloud:3.27.0")
```

So the Google Cloud artifact sits next to `anthropic-java` in either build tool.